**Parsing recorded Claude messages from a trace**

Code that reads prompts or replies out of Claude traces can't assume the Messages API shape. A request sent as `{"role": "user", "content": "Why is the sky blue?"}` is recorded by the Anthropic Python SDK as a role plus a list of typed parts, serialized to a JSON string:

```
[{"role":"user","parts":[{"type":"text","content":"Why is the sky blue?"}]}]
```

A system prompt was recorded as `[{"type":"text","content":"Answer in one short sentence."}]`. This is the OpenTelemetry GenAI conventions' format. It applies to `gen_ai.system_instructions`, `gen_ai.input.messages`, and `gen_ai.output.messages`, which the beta tracing feature writes only in the `content` content mode.